A coding assistant has a Stop button, and pressing it makes the app quit reading Claude's streamed reply. The developer needs the next question to go through cleanly. The app uses the SDK helper for message threads (Claude API beta, header `message-threads-2026-08-12`), which keeps the conversation on the server and sends only new messages each turn.

The helper records a streamed response when the stream reaches the `message_stop` event, so normal turns should be read to the end. When the Stop button cuts reading short, end the stream so that the thread is free for the next turn:

- Python: leave the `with` block.
- TypeScript: leave the loop or call `abort()`.
- Go: call `Close`.
- Java, Ruby and PHP: call `close()`.
- C#: dispose of the enumerator, which leaving `await foreach` does.